**Can I scrap my separate tracking for claude.ai plan users?**

*Good news, I think: some rows from the Claude Code Analytics API say `"customer_type": "subscription"`. So our Pro and Max people are covered and I can drop my other reporting?*

Keep the other reporting. The `customer_type` field, which gives the type of customer account, takes two values, `api` and `subscription`. Whichever one a record carries, it describes usage authenticated against your Claude Console organization. Seeing `subscription` doesn't mean claude.ai subscription-plan usage is being reported.

Someone who signs in to Claude Code with Pro, Max, Team, or Enterprise has their usage attributed to their claude.ai organization, and this API leaves it out. For the Pro and Max users you mention, OpenTelemetry export is the tracking option that applies, since it works on any plan.